On Claude Platform, Legacy zero data retention (Legacy ZDR) rules out turning on Enterprise Frontier Safeguards (EFS) in a customer's linked workspace. A linked workspace is one tied to a single customer's user profile. When that workspace is on Legacy ZDR, the platform can't enable EFS there. It creates a new linked workspace for the same customer and then moves the customer's traffic to the new one.